**Repairing files so a Claude Design project can become an artifact**

Getting problem files in a standalone Claude Design project ready for Claude begins with downloading the project, so removed files still exist somewhere. Renaming solves "With a name an artifact can't use." Shrinking addresses "Too large for an artifact," converting addresses "A kind an artifact can't hold," saving again addresses "Can't be opened," and fixing the file addresses "With characters that can't be read"; removal is an alternative for those four. For files marked "Can't go in an artifact," removal is the fix.